The state library's staff never use the fleet maintenance system, yet its tools reach them because the tenant administrator set it up for everyone under the name `fleet`. Hana, the library's organization owner, would like to delete it for her staff and finds no way to.

Claude for Government does not let an administrator remove a connector (a link between Claude and a service's Model Context Protocol server) that is inherited from a level above. Hana can still stop it from reaching members at her level, unless a level above has locked the **Connectors** card. She opens **Settings > Config**, opens the **Connectors** card and clicks **Add connector**. She gives the new entry the same name, `fleet`, and selects no products under **Apply to**. Her entry replaces the inherited one for library members, and with no products selected it is delivered nowhere.